The `rmcp` entry in `Cargo.toml` brings the Model Context Protocol (MCP) SDK for Rust into a project. For the stdio weather server in the MCP tutorial, the entry specifies version `3.4` and turns on three features: `server`, `macros` and `transport-io`.

```toml
[dependencies]
rmcp = { version = "3.4", features = ["server", "macros", "transport-io"] }
```

The crate requires Rust 1.88 or higher.